A learner who wants a structured course on the Model Context Protocol (MCP), with separate parts for servers and for clients, can find one on Claude Academy. The material comes in four parts: an introduction, a hands-on part about MCP servers, a part about connecting with MCP clients, and a final part for assessment and wrap-up. That four-part course is titled "Introduction to Model Context Protocol".